The name `claude-ai` was reserved in Claude Code 2.1.282, and version 2.1.283 (September 25, 2026) reverted that reservation. After the revert, skills, commands and workflows with that name loaded again, as did MCP servers' skills and prompts so named. Rules written as `Skill(claude-ai:*)` were ordinary prefix rules from 2.1.283.